**My Zoom app needs to send email. What's the difference between the two write scopes for mail?**

The difference is whose mailboxes the app can reach. An OAuth scope is a named permission that an app requests, and Zoom's classic OAuth scopes include two write scopes for mail. The classic-scopes reference in the Zoom plugin for Claude (in the anthropics/knowledge-work-plugins repository) describes `mail:write` as "Read and write user’s own mailbox content." It describes `mail:write:admin` as "Read and write all mailboxes' content under the account, and account level settings." So `mail:write` is limited to the one user's own mailbox, while `mail:write:admin` extends to every mailbox under the account and also takes in account-level settings.